Compacting, in which Claude replaces the earlier part of a long conversation with a summary, affects how much each message sends in Claude Desktop on Claude for Government. Until it takes place, every message sends the whole conversation. A longer conversation therefore uses more of your allowance, and responses can take longer to start. A 1M context window, about one million tokens, makes compacting happen later than a 200K window does.